`POST /v1/skills/{id}/versions` is the Create Version operation of the Claude Platform Skills API. It creates a new version of an existing skill, identified by the `{id}` segment. For a skill with the ID `skill_abc123`, the request line looks like this:

```
POST /v1/skills/skill_abc123/versions
```

Sending `GET` to the same path lists that skill's versions. Creating a new skill is a different operation, `POST /v1/skills`.